**Controlling the environment of an approved MCP server in Claude Code**

Certain environment variables alter what `node` loads when it starts, so two MCP servers launched with `node server.js` can behave differently depending on their `env` values. An allowlist or denylist entry can't tell them apart: Claude Code doesn't compare `env` when it matches a `serverCommand` entry such as `["node", "server.js"]`, and any values pass. To decide the `env` values as an administrator, write the server's definition into `managed-mcp.json` instead of relying on a command entry in `allowedMcpServers`.